**What path does my data take when Claude calls an internal MCP server through a tunnel?**

I'm new to MCP tunnels in Claude Enterprise. Which part of the trip does the tunnel cover?

**Answer:** It protects traffic between Anthropic and the tunnel stack, the components running in your network, including the tunnel client and the proxy. When a member uses an MCP server from Claude, the data makes three hops:

1. **Member's app to Anthropic.** Tool arguments and results pass through Anthropic's content delivery network (CDN), like any other Claude request or response.
2. **Anthropic to your proxy.** The request crosses the CDN and arrives at the proxy over the tunnel client's connection.
3. **Proxy to MCP server.** The proxy decrypts the request and forwards it along a route to the server.